When Claude conversations keep hitting length limits, or when a library of connected services has reached 10 or more, loading only the connectors that a request needs leaves more room for the work itself. The Tool access option suited to both situations is On demand. Its cost is a possible additional search step ahead of using a connector. Every user of Claude, Cowork, Claude Desktop, and Claude Mobile can switch to it.